**Plugin hooks on macOS in Claude Desktop v7.37095.0**

Plugin hooks, which can block actions, changed how they run on macOS in Claude Desktop v7.37095.0 (2026-11-24). The change covered Cowork and Chat, and also the Code tab of third-party deployments. As a result, some hooks could block actions that they hadn't blocked before. The release notes advised testing plugins' hooks on one Mac running this version before letting other computers update.